Reading a payroll vendor's draft terms, a commercial counsel wants to confirm what the vendor actually promises to do with the data and how it will help when problems arise.

The checklist for Data Processing Agreements (DPAs) in Anthropic's compliance-check skill, part of its legal plugin, sets out these processor obligations. The processor, here the vendor, must commit to processing only on the controller's documented instructions, with an exception for legal requirements. Personnel authorized to process the data must have committed to confidentiality. Appropriate technical and organizational security measures must be described, with reference to GDPR Article 32.

The checklist also covers assistance: the processor will help the controller respond to data subject requests and will assist with security obligations, breach notification, data protection impact assessments (DPIAs) and prior consultation. The skill gives no legal advice, so its assessments need review by qualified professionals.